**Q: I'm building a little bot on Linux with Zoom's Video SDK and I'd like it to play its own audio into the session. How do I push audio in?**

Use the virtual microphone interface, `IZoomVideoSDKVirtualAudioMic`, which exists for audio injection. The Zoom plugin for Claude (`anthropics/knowledge-work-plugins`) lists four callbacks for it in its Linux API reference: `onMicInitialize`, `onMicStartSend`, `onMicStopSend` and `onMicUninitialized`. The first one gives you an `IZoomVideoSDKAudioSender*`. That sender's `Send` method takes the data, its length and the sample rate, and returns a `ZoomVideoSDKErrors` code.

```cpp
class IZoomVideoSDKVirtualAudioMic {
public:
    virtual void onMicInitialize(IZoomVideoSDKAudioSender* sender) = 0;
    virtual void onMicStartSend() = 0;
    virtual void onMicStopSend() = 0;
    virtual void onMicUninitialized() = 0;
};

class IZoomVideoSDKAudioSender {
public:
    virtual ZoomVideoSDKErrors Send(char* data,
                                   unsigned int dataLength,
                                   int sampleRate) = 0;
};
```